**Q: Do I really have to build JSON just so Claude knows which branch I'm on when Claude Code starts? It feels like overkill for one line of text.**

No. Claude Code adds the plain-text stdout of a `SessionStart` hook (the hook that runs when a session starts or resumes) to Claude's context, so a hook whose only job is adding context can simply print it:

```bash
#!/bin/bash
echo "Current branch: feat/auth-refactor"
```

The JSON route is the `additionalContext` field inside `hookSpecificOutput`. It is a string that Claude Code adds to Claude's context at the start of the conversation, before the first prompt. Use that form when the same hook also returns other fields, such as `sessionTitle`.